**An operations agent with approved shell access and unreviewed GitHub calls**

Consider a Claude Managed Agents agent that must ask before running shell commands, has the web tools off, and lets the server evaluate its other built-in tools and its GitHub MCP calls. The MCP choice carries a risk, since third-party calls can then run without anyone reviewing them; keep the `always_ask` default there unless fewer approvals were requested. Declare `{ "type": "url", "name": "github", "url": "https://mcp.example.com/github" }` in `mcp_servers`, then mix `auto` and `always_ask` in `tools`:

```json
[
  {
    "type": "agent_toolset_20260401",
    "default_config": { "permission_policy": { "type": "auto" } },
    "configs": [
      { "name": "bash", "permission_policy": { "type": "always_ask" } },
      { "name": "web_fetch", "enabled": false },
      { "name": "web_search", "enabled": false }
    ]
  },
  { "type": "mcp_toolset", "mcp_server_name": "github", "default_config": { "permission_policy": { "type": "auto" } } }
]
```